An outside attorney has been hired to check a client's advertising copy before it ships. While opening the engagement, she has to say what kind of work it is and how sensitive it is.

Both choices come up in the intake interview run by `/product-legal:matter-workspace new <slug>`, part of the `matter-workspace` skill in the product-legal plugin of Anthropic's `anthropics/claude-for-legal` repository.

For matter type, the skill tells Claude to read the plugin's practice profile for typical categories. The product-legal types are launch, feature review, marketing claim review, risk deep dive, product area (standing) and other. Her assignment fits marketing claim review.

For confidentiality level, the intake offers three options: standard, heightened and clean-team. Choosing heightened prompts extra care in cross-matter settings.